**Finish setup** appears on the page of a company's application for Enterprise Frontier Safeguards (beta), and clicking it leads to the terms. It's relevant when the feature's card in the Verification Portal shows **View**, meaning the company already applied. If the application's page lacks **Finish setup**, wait for the decision. A card showing **Apply** means you need to apply first. On Claude Models on Google Cloud (Anthropic managed), ask your Anthropic account team or contact support if the portal won't open or none of these cases explains your lack of access.